**Q: I got `npm install (bot) failed` while setting up Agent Battle on my work laptop. My hunch is that it's our company's npm registry. Plausible?**

Yes, your hunch matches the playbook. The `/cwc-setup` Claude Code command for the Agent Battle workshop (anthropics/cwc-workshops) treats that error as likely caused by a corporate registry. Its fix deletes `node_modules` and `package-lock.json` inside the `bot` directory, then reinstalls from `https://registry.npmjs.org`:

```bash
(cd bot && rm -rf node_modules package-lock.json && npm install --registry=https://registry.npmjs.org)
```

After the install, run `./setup.sh` again. The script is idempotent, so repeating it after the failed attempt is safe, and the playbook expects a re-run after each fix.